An internal gateway relays Claude API replies to several company apps. Its developer wants to look at the headers first and then decide how to consume the body, but the call she uses has already read the whole body by the time it returns.

She is using `.with_raw_response` in the Anthropic Python SDK. That property exposes the raw HTTP response and reads the full body as the request is made. The exception is a method that streams its result, as with `stream=True`.

The better match is `.with_streaming_response`, a context manager that leaves the body unread until she calls a reading method. To take everything at once, she calls `.read()`, `.text()`, or `.json()`. To take it in pieces, she uses `.iter_bytes()`, `.iter_text()`, or `.iter_lines()`. To get the object that the API method normally returns, she calls `.parse()`.